Agents can be limited to tightly scoped permissions before Claude Code's auto mode classifier makes any decision about an action. One company achieves this by sending MCP traffic through a governed proxy layer that applies tool guards and prompt inspection, so auto mode is not the only protection in place. Anthropic described this defense-in-depth arrangement in August 2026, and the company is Gusto, the SMB technology company.